# Troubleshooting: Anthropic Has Asked Us to Implement Its Safeguards for Minors

**Situation.** An organization lets minors interact directly with a product that incorporates Anthropic's API, and Anthropic has asked it to implement the child-safety recommendations.

**Why this happens.** Anthropic periodically audits organizations for compliance with its safeguards for serving minors. It may make such a request when two conditions hold together: the organization has a high violation rate, and it has not implemented the safety recommendations.

**What is at stake.** The account may be suspended or terminated in either of two cases. The first is failing to implement the recommendations once Anthropic has requested them. The second is a violation rate that continues to be high. The second case stands on its own, so a response has to bring violations down as well as add features.

**What to check.**

1. *Which of the organization's own safety measures exist?* Anthropic's examples are age verification systems, content moderation and filtering, monitoring and reporting mechanisms, and educational resources and guidance for minors. These four are not an exhaustive list, and a given product may call for more.
2. *Is the product leaning entirely on something that Anthropic supplied?* Anthropic may make available technical measures that tailor the experience for certain end users, including minors, such as a child-safety system prompt. Such measures are not infallible and belong beside the organization's own safety features. When Anthropic provides that prompt, the organization should implement it as one element of a comprehensive suite.

**Resolution.** Implement the requested recommendations, and fill the gaps that the two checks reveal.